**Q: Minimal Python skeleton for a Claude agent that handles one tool call per turn?**

This version uses the Anthropic Python SDK and the Messages API with `claude-opus-5-6`. It assumes `tools` holds your tool definitions, `messages` starts with the user's request, and `run_tool(name, tool_input)` is your own function that executes a tool.

```python
import json
import anthropic

client = anthropic.Anthropic()

def ask_claude():
    return client.messages.create(
        model="claude-opus-5-6",
        max_tokens=1024,
        tools=tools,
        tool_choice={"type": "auto", "disable_parallel_tool_use": True},
        messages=messages,
    )

response = ask_claude()
while response.stop_reason == "tool_use":
    tool_use = next(block for block in response.content if block.type == "tool_use")
    result = run_tool(tool_use.name, tool_use.input)
    messages.append({"role": "assistant", "content": response.content})
    messages.append({"role": "user", "content": [{
        "type": "tool_result",
        "tool_use_id": tool_use.id,
        "content": json.dumps(result),
    }]})
    response = ask_claude()
```

Every pass picks the first `tool_use` block, runs it, records both turns, and repeats the request with identical arguments. Because only one block gets read, each request sets `disable_parallel_tool_use`.